A `/model` switch in Claude Code reaches beyond the main conversation to subagents that inherit the main conversation's model. Claude Code resolves such a subagent's model from the one your session is using when Claude starts it. Switch to Opus before Claude delegates research or test runs to one of these subagents, and that work runs on Opus too. To keep a custom subagent on a smaller model, set `model` in its definition.